A board-game publisher is repurposing `#playtest-feedback` for its next title. The team wants Claude's configuration back to a blank slate without losing the past sessions or what Claude remembers.

That calls for a channel reset in the Claude Tag API (beta, Claude Enterprise organizations only), which keeps the channel's sessions and memory:

1. Clear each setting except a reply mode, which can't be cleared.
2. If the request returns `runner_pool_restricted`, resend it without the environment setting.
3. To also remove the channel's own Claude Tag Bundle attachments, detach each Bundle.

One consequence deserves a check. After the reset, the channel inherits whether Claude is on, so Claude's state there may differ from before. Reading the channel with `include_inherited` (Java and PHP `includeInherited`, C# and Go `IncludeInherited`) matters here, because a read without it shows inherited settings as `null`.